The Teaching AI Fluency final quiz on Claude Academy reviews three areas of the course. The first is how to teach the 4Ds. The second is the pair of loops named Delegation-Diligence and Description-Discernment. The third is the set of assessment and assignment strategies that the course presents. These topics are spread over the quiz's 12 questions.